Yusuf asks Claude Code on his Mac to launch his app and press its buttons, but it has no way to do so yet. He begins searching for a package to install.

What he needs already comes with Claude Code. Computer use, which lets Claude open apps, click, type and see the screen, is a built-in MCP server named `computer-use`, and it is off by default. In a project where the server shows as disabled, Yusuf opens an interactive session and runs:

```text
/mcp
```

He selects `computer-use` in the server list and chooses **Enable**. Should Claude Code ask **Turn on computer use?**, he answers **Turn on**. macOS permissions are requested the first time Claude tries to use the computer. The CLI feature needs macOS 14 or later and a Pro, Max or Ultra plan, or Team or Enterprise in public beta.